**Q: I used to open a GET stream to hear when an MCP server's tool list changed. How do I get those updates on the current spec?**

Revision 2026-07-28 of the Model Context Protocol (MCP) Streamable HTTP transport removed the GET stream endpoint. To receive server-initiated change notifications, your client POSTs a `subscriptions/listen` request that includes a notification filter. The server's response is a long-lived Server-Sent Events (SSE) stream.

That stream delivers only the notification types you opted in to, for example `notifications/tools/list_changed` for tool list changes and `notifications/resources/updated` for resource updates. A type left out of your filter will not arrive. Request-scoped messages like `notifications/progress` never appear here either; they flow on the response stream of the request they relate to.